A podcast producer wants a promotional clip for a new season. His wish list has several parts: on-screen text for the spoken words, a narrated intro, graphics that move with the theme music, and footage of the show's website. Before trying a tool, he wants to know whether one plugin claims to handle all of it.

HeyGen's listing for the HyperFrames plugin in the Claude plugin marketplace lets him check item by item. According to HeyGen, the plugin covers captions, voiceovers, audio-reactive visuals and website-to-video capture for HyperFrames, and these four correspond to his four needs. HeyGen also lists two further areas: compositions, and GSAP and runtime adapter animations.

All six areas are HeyGen's own description of the plugin, whose approach the company states as "Write HTML, render video."